On her desktop, Amara has a Claude Code session that just found why a data pipeline drops rows. A second session on her laptop is writing the fix. Until now she has carried findings between them by pasting text into a chat with herself.

Cross-session messaging removes that step. It lets Claude list and message her other Claude Code sessions, whether they are on the same machine, on another machine, or in the cloud. Amara can ask Claude in the desktop session to pass the finding to the laptop session.

It applies to sessions she runs herself, including ones she dispatches from agent view, the research-preview screen for background sessions. Those sessions can pass findings and status between themselves. Cross-session messaging supports parallel work, but it is not a way to run agents; it connects the sessions she has.